**`workflow_run.status_ended` (Claude Managed Agents, beta)**

`workflow_run.status_ended` reports that a workflow run, background work started by a Claude Managed Agents session's agent, has ended. Each run emits it once, as the final one of its `workflow_run.*` events. The `result` object says how the run ended, through `result.type`:

- `completed`: the run's plan, a program the agent wrote, finished.
- `error`: the run failed or reached its time limit, and `result.error` gives the reason.
- `stopped`: the agent stopped the run.